A user of Claude Desktop on third-party (3P) who signs in to a plugin server outside **Code** leaves that sign-in on disk when the device runs Windows or Linux. On those platforms the app stores it unencrypted, so protection at rest depends on the device's full-disk encryption. The sign-ins are in a file named `.credentials.json`, found under `plugin-mcp-auth/` and `connectors/*/plugin-mcp/` in the application-data directory.